**Decision guide: awkward citations in a nonconformance report**

The requirement-citation reference of the `ncr-writeup` skill, part of Anthropic's Claude for Manufacturing plugin, says a missing requirement citation is the single most common way a nonconformance record is written badly. A quality manager reads the citation first, which is why the skill is strict about it. The questions below cover how Claude is told to handle the cases where citing is hard in a nonconformance report (NCR).

**Has the document been revised since the part was made?**
Cite the requirement as it stood at the revision the part was actually built to. The current revision is not the default.

**Do two revisions disagree?**
Record both, and state which one the part was made against. Taking the newer one without saying so is ruled out.

**Did the search find no requirement?**
Say what was searched, to spare the next person from repeating it. The skill's illustration names the drawing revisions, the internal spec and the customer flow-down that were checked, explains that the characteristic is either uncontrolled on that feature or specified somewhere Claude cannot see, and declares the NCR blocked until someone confirms which.

**Is the finding an impression, such as "it sounded rough" or "the colour is off"?**
Capture it as observed, set `is_subjective: true`, and state plainly that no measurable requirement was cited. An experienced inspector's eye counts as genuine evidence, and these observations are often right.

**Would a number make the impression look more solid?**
Do not invent one. Ask instead whether the characteristic could be measured; frequently it can, and no one did it.